**We run long-lived OpenShell sandboxes. Is it safe to set a lifetime on the gateway's JWTs?**

There was a failure on an older release, and its status on the newer one is unknown. Anthropic's claude-quickstarts openshell-policy project found that on NVIDIA OpenShell 0.0.116, with `gateway_jwt.ttl_secs` set, a sandbox older than that time to live lost its supervisor-to-gateway channel with `ExpiredSignature`. Nothing renewed the token. Log and denial flushes stopped, the policy no longer refreshed, and `sandbox exec` failed. The project's ISSUES.md lists this as not yet re-checked on 0.1.2. The project itself leaves `ttl_secs` unset, and it notes that long-lived sandboxes are the kind that would hit the problem.